**Do I need a different configuration profile per user or per laptop when rolling out Claude Desktop for Claude for Government? And does the URL contain a secret?**

One profile covers everyone. The bootstrap address, which is the `bootstrapUrl` value that points Claude Desktop at Claude for Government, is identical for all devices and all users in an agency. Nothing in it identifies a person and it holds no credentials, so you can safely push the same configuration profile across the entire fleet. A request sent to that address is refused unless it comes with a signed-in session.